Dmitri wrote a tidy Python function for date arithmetic and wants Claude, running on Amazon Bedrock, to call it from his freight-planning app. His workaround so far is a paragraph in the prompt explaining which arguments the function takes and whether each one is text or a number.

Tool use has a structured place for that information. In the Claude Academy course "Claude with Amazon Bedrock", every tool function offered to Claude comes with a corresponding JSON schema, a specification that defines the expected parameters and their types. The function `add_duration_to_datetime` pairs with `add_duration_to_datetime_schema`, and `set_reminder` pairs with `set_reminder_schema`.

The schemas, not the functions, go into the tools array:

```python
tools=[
    get_current_datetime_schema,
    add_duration_to_datetime_schema,
    set_reminder_schema
]
```

Dmitri writes a schema for his function, adds it there, and adds a branch for its name in his routing function.